An empty transcript behind an error banner heals itself when the user sends a message, because sending always re-awaits the history load; a hiccup in the live tail also triggers a retry. It arises when the first history fetch fails but the stream is fine. Similarly, a pair of waiting custom-tool calls with failed result POSTs may drift out of step on their single backoff timer, yet each success or failure re-sweeps the pending set. Only silent exhaustion of one call's attempts stalls them hard. Both are known edges that the assistant-ui × Claude Managed Agents quickstart deliberately left unfixed as not worth the complexity.